**Import failures without a specific explanation**

Some failed imports in Claude Desktop on third-party (3P) have a cause that the wizard has no dedicated message for. Your claude.ai export may be valid in these cases. You see **Couldn’t import this export**, **Import failed**, or **Your claude.ai export didn’t import**, and if signing in is the only way you can import, the text tells you to sign in and fetch the export once more. Under the message the wizard prints a code, such as `IMPORTER_EXIT`.